**One line in a shared request builder**

A ferry operator's timetable bot builds all of its Claude API requests in a single helper function. The day the model changes from Claude Sonnet 5.5 to Claude Sonnet 5.6, every passenger question fails with a 400 error whose message begins:

```text
"thinking.type.between_tools" is not supported for this model.
```

The helper still contains the setting that turns thinking off on Claude Sonnet 5.5:

```text
thinking: {"type": "between_tools"}
```

Claude Sonnet 5.6 rejects that value because it runs every request with adaptive thinking. The developer can delete the `thinking` field or replace its value with `{"type": "adaptive"}`. Since the bot used to run with thinking off, it should move to adaptive thinking at `low` effort, and its response handling needs a review because replies can now start with `thinking` blocks.